Yuki's instructions for a ski-resort snow report bot say only "use the docs search" when Claude Code needs Claude API details. She wants to replace that vague phrase with the complete name that the tool has inside Claude Code.

The tool she means comes from the Claude Platform docs MCP server, a server that gives an agent tools for reading live Claude Platform documentation. In Claude Code, the full name of such a tool begins with `mcp__`, followed by the server name. For example:

```
mcp__claude-platform-docs__search_docs
```

Here the server name is `claude-platform-docs` and the tool is `search_docs`. The server part is what Yuki should look at, because a tool belongs to this server only when the server's name contains `claude-platform`. A `search_docs` tool from any other server is a different tool, however similar it looks in the list.